A Claude Enterprise report filtered by `chat`, `cowork`, or `chat_cowork_unified` can miss some Claude Science plugin use that it used to include, although earlier usage stays where it was recorded. Both the Usage and Cost Analytics API and the Claude Enterprise Analytics API's usage and cost reports are affected. The fix is to extend the product filter with `science`, a value that brings in Claude Science app usage too.